Questions about how a Google Ads budget is pacing, what the impression share looks like, which bid strategies are in use, how target CPA (cost per action) or target ROAS (return on ad spend) is set, and what reallocation options exist all fall to one review skill. Within the Google Ads Optimizer plugin by Automations.app in the Claude marketplace, that skill is `google-ads-budget-bidding`.